Marek is writing internal notes on the Zoom plugin for Claude and notices that his client shows one tool as `zoom-mcp:recordings_list`, while a colleague's notes say `recordings_list`. He needs to know which spelling to write down.

The plugin's `zoom-mcp` skill settles it. Some MCP clients put the server name in front of each tool in their interface, which produces labels like `zoom-mcp:recordings_list`. That prefix comes from the client, and the skill treats the raw tool names as authoritative. The current tools on the main Zoom MCP server are:

```text
get_meeting_assets
search_meetings
get_recording_resource
recordings_list
```

Marek writes these four names without a prefix and adds a line saying that a client may display them with a namespace.